**Two different models ended up serving one auto-resumed turn, and the token counts look low. What am I missing?**

You're seeing only the last model's share. When the Claude SDK automatically resumes a Resumable Messages (beta) turn, `usage` normally gives the total for the whole turn, across all the requests the SDK sent. The exception is a turn served by more than one model: `usage` then covers just the last model.

Read `usage.iterations` to get the full picture, because it covers every model that served the turn. For a turn handled by a single model, `usage` is already the turn total and needs no adding up on your side.